An optional input on a TypedDict tool schema in Claude's Python Agent SDK is one that the `tool()` decorator keeps out of `required`, and wrapping the key's type in `NotRequired` achieves that.

```python
from typing import NotRequired, TypedDict  # Python 3.11 and later


class ForecastArgs(TypedDict):
    latitude: float
    hours: NotRequired[int]
```

That import line works on Python 3.11 and later only. On Python 3.10, where `typing` lacks `NotRequired`, take both `TypedDict` and `NotRequired` from `typing_extensions`. The SDK installs that package on 3.10.